On a Monday review, Priya learns that a colleague at her accounting software firm edited a Claude Managed Agents agent outside Terraform. One helper entry, which she had written as the agent pointing to itself, was swapped for a different agent. Her Terraform plan says nothing about it.

That behavior is documented for the `anthropic_beta_agent` resource of the Anthropic Terraform provider. Under `multiagent.multiagent_20261001`, both `subagents.enabled` and `workflows.enabled` have a `predefined_agents` list. Each entry offers two optional nested attributes: `agent`, which references an agent by ID, and `self`, an empty block.

```terraform
predefined_agents = [
  { self = {} },
  { agent = { id = anthropic_beta_agent.reviewer.id } },
]
```

If a `self` entry is replaced with another agent outside Terraform, the plan does not show the change. A clean plan therefore does not confirm that Priya's `self` entry is still in place.